A single edit repairs two different effort failures in the Claude API. One failure happens when thinking is off and a per-message effort change moves the conversation to a different level, with a message saying effort "cannot change". The other happens when thinking is off and effort is `xhigh` or `max` on Claude Haiku 5.5, Claude Sonnet 5.5 or Claude Opus 5, with a message saying the level "is not supported". Both are separate 400 errors, and both end by suggesting "enable thinking". That shared edit is the switch to adaptive thinking, `{"type": "adaptive"}`.